fakechat belongs to the set of Anthropic's channel plugins, whose other members are Discord, iMessage and Telegram. Its files sit in the `/external_plugins` folder of the anthropics/claude-plugins-official repository on GitHub. That folder also holds third-party plugins that were added before submissions moved to claude.ai/directory/manage, while the separate `/plugins` folder holds internal plugins developed and maintained by Anthropic.